**Multiple compactions in one request with web search**

*Q: I thought compaction could happen at most once per API call. My Claude request uses web search, and it looks like it compacted more than once. Is that a bug?*

That behavior is expected. Threshold compaction (beta, `compact_20260112` edit on the Claude Messages API) summarizes older context when input tokens reach your trigger. When a request uses server tools such as web search, the trigger is checked at the start of each sampling iteration, so there is no once-per-call limit.

Compaction might therefore occur several times within a single request. Whether it does depends on your trigger threshold and on how much output is generated. Because compaction is billed as an additional sampling step, sum all entries in `usage.iterations` to see what the request consumed.